To move through nested folders in a Kiteworks instance, or to create, rename, move, or delete a folder there, an AI assistant can rely on a plugin from the Claude marketplace. These abilities are grouped under the heading Folder Operations in the feature list of the Kiteworks MCP Server, which connects assistants to Kiteworks using the Model Context Protocol (MCP).